On Rafael's mobile team, "shipped" has a particular meaning, and the team likes its retro themes phrased in its own style of discussion prompt. As tech lead, he prepares the retrospective with Claude Cowork, and he doesn't want to explain those conventions again every two weeks.

The fitting step is to create a project from his retro working folder. That folder is where he keeps the retro template, the running action-items list and last sprint's retro, and it is where Claude reads the format and writes the new retro and on-call handoff. Once the folder is the basis of a project in Claude Cowork, the team's definition of "shipped" and its discussion-prompt style carry over every cycle.